Printing a vaulted API key from sandbox code in Claude Managed Agents (beta) shows an opaque stand-in value, yet a request carrying that stand-in in a header reaches the service with the real key. The swap occurs at egress, as the request leaves the sandbox. It requires a destination among the credential's allowed hosts, and it touches headers and body while leaving the URL path alone. This behavior belongs to the `environment_variable` vault credential, which self-hosted sandboxes do not yet support.